Artemis, the Claude-based security platform, takes less than an hour to integrate, according to Anthropic's case study. Customers begin receiving environment-specific intelligence within minutes of connecting their first data source. The case study also cites environment-specific intelligence within 24 hours of initial integration, which highlights gaps in security posture and opportunities to optimize cloud spend.